A web developer at a charity asks Claude to clear out his build directory, as he has done many times in Bypass permissions mode. This time the command is turned down without any approval dialog, and other shell commands have begun asking first.

His organization has `blockReadsOutsideWorkingDirectories` on, and Claude Desktop v6.28899.2 (2026-11-19) tightened that managed key. In Code sessions with the key on, in both Auto and Bypass permissions modes, more shell commands ask first. One pattern gets no prompt at all: a command that changes folder and then deletes everything there is refused. An example is:

```bash
cd build && rm -rf *
```

There is no dialog in which he could approve that command, so waiting for one or retrying the same line won't help. The extra prompts on other commands are likewise expected while the key is on in those two modes.